The Autonomous Coding Agent Demo in Anthropic's claude-quickstarts repository produces an application that can be run once the agent completes or pauses. The user changes into the project's folder, `generations/my_project` in the README's example, and runs `./init.sh`, the setup script created by the agent. A manual route with npm is typical for Node.js apps. The app is typically available at `http://localhost:3000` or similar, and the agent's output or `init.sh` gives the exact URL.

```bash
cd generations/my_project
./init.sh

# Or manually (typical for Node.js apps):
npm install
npm run dev
```